`claude-science stop` stops the standalone Claude Science app on a remote server, and it's the first step in moving that server's work into Claude:

```
claude-science stop
```

Next, if the institution's data policies allow it, copy the **orgs** folder from the app's data folder on the server (`.claude-science` in the home folder, unless another location was chosen) to a computer. Then open claude.ai/move-claude-science on that computer, follow the usual steps, and choose the copied folder.